While writing handover notes for a ski resort's guest assistant, a contractor lists each API route the service calls and what is known about it. The assistant answers questions on lift hours and rental terms, naming the resort page behind each answer. One entry is unfinished: which route the attribution feature's data handling status refers to.

That feature is search results on Claude Platform, in which retrieved pages travel as `search_result` blocks that Claude can cite once `citations.enabled` is `true`. Its data handling status has two parts: eligible for zero data retention, with restrictions applying to Covered Models, and eligible for HIPAA readiness.

Both statuses apply to the Messages API endpoint `/v1/messages` with a `search_results` source, which is the only applicable endpoint named. The contractor attaches them to that route, keeping the Covered Models restriction beside the retention entry. The block type is singular, `search_result`, while the source name is plural.